**I have a long Managed Agents session with several threads going at once. Is scrolling the whole transcript really the only way to find a moment in it?**

No, use the timeline minimap. It is part of the Claude Console's session viewer for Claude Managed Agents (beta), and it plots the session's activity over time in an overview that you can zoom. In a multiagent session, every thread gets a lane of its own. Selecting a lane switches the view to that thread. Selecting a mark on the timeline takes you directly to the event it stands for, so you can spot the period you care about and go straight there.